**Q: My manager wants our organization's cost report pulled from a Go job. What do I call, and what comes back?**

Call `client.Beta.Organization.Analytics.CostReport.List`, which is in the beta part of the Anthropic Go SDK. It sends GET /v1/organizations/analytics/cost_report. The arguments are a `context.Context` and a query of type `anthropic.BetaOrganizationAnalyticsCostReportListParams`.

```go
// query is an anthropic.BetaOrganizationAnalyticsCostReportListParams
report, err := client.Beta.Organization.Analytics.CostReport.List(ctx, query)
```

What comes back is a `*pagination.ReportPageCursor[anthropic.BetaAnalyticsCostReportTimeBucket]` and an error. `List` is the only method on `CostReport`. A similarly named resource, `client.Beta.Organization.Analytics.Cost`, calls GET /v1/organizations/analytics/cost and returns pages of `anthropic.BetaAnalyticsCostItem`, so check that your job uses the one you intend.